Assuming that the top setting must give the best result, a language school's developer generates each full semester syllabus in one request to Claude Fable 5.1 at `max` effort. Teachers complain about the wait, and nobody has compared quality with a lower level.

The recommended starting effort for Claude Fable 5.1 is `high`, and running long single-request deliverables there is the simplest approach. At `xhigh`, and especially at `max`, the model can think for longer before it begins the reply. It might draft much of the syllabus in its thinking and then write it a second time as the answer, which adds waiting and output tokens.

The developer should switch the job to `high`, then compare syllabuses across levels. Moving to `xhigh` or `max` is warranted only where a quality gain has been measured. At those levels, `max_tokens` must leave room for both thinking and reply.